**`fallbacks` list validation**

The `fallbacks` list in a Claude API request names models that can take over if the requested model declines. Each entry is checked against the permitted fallback models of the requested model. The entry that comes before it in the list plays no part in the check. Access matters too: if you can't access a model, it is treated as not permitted, even when it belongs to the requested model's permitted set.